To see how much each connector was used in an organization on a particular day, the Claude API offers a dedicated analytics call. Its figures are split by connector, they relate to one given day, and they are paged through with a cursor, a marker of where the listing resumes. This call, which is in beta, is named Get Connector Usage, and it is made with the HTTP GET method on the following path:

```
GET /v1/organizations/analytics/connectors
```